A denied or failed edit can still turn up as a step when you review a Claude Code turn with the Replay Theater mod. The reason is timing: an edit is captured when its tool is called, before the user's decision or the tool's result. A step in this mod, which lives in the anthropics/claude-code-playground repository, therefore shows an edit Claude attempted, whether or not it was applied.